Base64-encoded data is what the Claude API returns when a retrieved URL points to a PDF, and the file is then processed as if it had been attached directly. For a webpage, the API gets the full text. The choice of when to retrieve is made by the model, for example `claude-sonnet-5-6`, using the prompt and the URLs available, and its answer after analyzing the content may include citations. This flow describes the Claude Platform web fetch tool.